**Q: I've managed volunteer data in spreadsheets for years. What does Claude's tracker look like, tab by tab? Is it more than a flat contact list?**

It is more than a contact list. In Claude Academy's volunteer management example, Claude builds an Excel workbook with five interconnected tabs:

- **Volunteer Directory:** contact info and roles
- **Hours Tracking:** monthly logs with auto-calculations
- **Training Tracker:** certification status with conditional formatting
- **Impact Dashboard:** summary metrics and charts
- **Reference Data:** dropdown lists and lookup tables

Formulas produce automatic totals, visual indicators show status, and filtered views make reporting easy. The example nonprofit requested it as part of fixing a fragmented setup in which 45 volunteers were tracked in scattered spreadsheets.